**Q: Claude Tag, federated Google identity, 403. Scope problem or permission problem?**

Look at which API returned the 403 with Google's own error body.

If it's a Google Cloud API, such as Cloud Storage, the OAuth scope isn't the cause, because those APIs accept the `https://www.googleapis.com/auth/cloud-platform` scope that federated agent access always requests. Check the IAM permission, then check for a VPC Service Controls perimeter, which reports `Request is prohibited by organization's policy`.

If it's an API that needs an OAuth scope of its own, such as the Google Drive, Calendar, or Gmail API, the scope is the cause. A federated connection can't reach those APIs, and they have to be connected another way.